`/apollo:prospect` is a skill in the partner-built Apollo plugin for Claude Code and Cowork. Its definition is kept in the GitHub repository anthropics/knowledge-work-plugins, at `partner-built/apollo/skills/prospect/SKILL.md`. The skill describes itself as a "Full ICP-to-leads pipeline", where ICP stands for ideal customer profile. A user writes out the ideal customer in plain English, and the skill returns a ranked table of decision-maker leads, each enriched with an email address and phone number.